**Default Workspace: settings that Anthropic refuses**

The Default Workspace is excluded from two changes on Claude Platform. Enterprise Frontier Safeguards (EFS) can't be turned on there, and Anthropic Human Review can't be turned off there. Anthropic refuses either attempt. A platform that offers EFS to its customers makes these changes in a workspace other than the Default Workspace.